**How IG Group Selected Claude for Work**

IG Group, which Anthropic's Claude Enterprise case study describes as a global leader in online trading and financial services, uses Claude for Work to streamline internal processes across its teams and departments.

The choice grew out of the conditions under which the company operates. IG Group works in a highly regulated financial environment that spans multiple international markets. Its teams have to produce high-quality content in different languages, navigate complex regulatory requirements and respond quickly when markets change. In adopting Claude for Work, the company aimed to give employees an AI solution that understood financial context, improved collaboration between teams, sped up content production and lessened its dependence on external agencies.

Selection was handled by the Data and AI transformation team, led by Olga Pirog. That team ran an experimentation program to assess both potential uses of generative AI and potential technology partners. Several AI providers were tested, and the case study reports that Claude consistently outperformed its competitors. "Claude could solve problems that other models could not," Pirog said. Her team was particularly impressed by two qualities: Claude's reasoning capabilities and its ease of use.

According to the case study, the trait that truly set Claude apart in this evaluation was its understanding of nuance and context, which it calls valuable for a global financial services organization where communication must be precise. Pirog said Claude's natural communication style won over her colleagues, and she described the experience this way: "It doesn't just provide information—it challenges your thinking, identifies overlooked areas, and offers valuable suggestions."